Designing the error classes for a Go client at a bike-share company, a developer wonders which fields can safely serve as the lookup key. For Claude Platform's Compliance API, the key is a pair: the HTTP status code and `error.type`. Both are part of the API contract, unlike message text, which might be reworded.

Most failures are identified by that pair alone. A few responses share the same status and type, and those need a second step. If the response carries `error.details.error_code`, use it. If it has no code, the message is what tells them apart.

Two 400 responses of type `invalid_request_error` show both paths. One carries the code `api_key_not_restricted_to_organization`, so the client matches on the code. The response reading "Compliance API is not enabled for this organization" is recognized by its message. The lookup order is status and type, then code, then message.